An end-to-end review of a Microsoft Advertising (Bing Ads) account can follow a set order, with conversion tracking at the start. Campaign structure comes afterwards, along with bid strategy against conversion volume, budgets, and lost impression share. In the Claude marketplace plugin Microsoft Ads Skills by PaidSync.ai, the skill that carries out this review is named `microsoft-ads-audit`.